# Worked Example: Running `/analyze-option-vol` on EURUSD

Suppose an analyst has the partner-built LSEG Financial Analytics Plugin from the anthropics/financial-services repository and wants a view of volatility in the euro-dollar pair. The analyst enters only the underlying:

```
/analyze-option-vol EURUSD
```

**Filling the gaps.** The underlying asset is the sole required input, so the analysis can proceed even if the analyst specifies nothing else. With no strike named, the default is ATM, meaning at the money. With no expiry date or tenor, the default is 3M, or three months. With neither call nor put chosen, both are covered.

**Building the surface.** EURUSD is an FX pair, so the tool to call is `fx_vol_surface`. From the surface, the command has Claude extract ATM vol at each tenor, the 25-delta risk reversal (which reflects skew between calls and puts) and the 25-delta butterfly (which reflects curvature).

**Checking what is available.** Pricing does not begin straight away. The command first calls `option_template_list` for EURUSD to identify which option types, expiries and strikes exist.

**Pricing.** Next comes `option_value`, called with the underlying, the strike and the expiry. Six values are taken from the result:

- premium
- delta
- gamma
- vega
- theta
- implied vol

Delta, gamma, vega and theta are the Greeks, which measure how the option's price responds to changes in the underlying, in volatility and in time. The workflow then moves on to realized volatility and the final report.